**Sending GitHub workflow inference through your own cloud account**

A team that wants Claude inference from a GitHub workflow to run in its own cloud account, rather than on the Claude API, can configure that in Claude Code GitHub Actions. The action's default is the Claude API, so the team has to override it. On the GitHub side, a provider input such as `use_foundry: "true"` tells the action which cloud to use. On the cloud side, the account is configured to trust the OpenID Connect (OIDC) token of the workflow. Both parts are needed to reroute inference.